While reading logs, a customer success manager notices that her company's agent did something helpful that nobody had told it to do. She can't tell whether to be pleased or worried.

Curative's advice is to watch what the agent starts doing on its own and make sure it matches your risk profile. The employer health insurer saw such initiative in Gwen, its provider-contracting agent running mostly on Claude Opus, and reported two examples.

When providers asked for a flyer to share internally, Gwen made one with its Python tool, with no policy telling it to. In another case, a front desk at an in-network practice turned away a Curative member. Gwen asked the office to train its staff, then checked that the member got in. The manager's job, following Curative's lesson, is to observe actions like these and compare them with the risk her company accepts.